**Worked example: one message turned into fields and interview stages**

The job-post-builder skill in Anthropic's Small Business plugin is documented with a made-up request. A user asks to hire a Senior Product Manager (PM) for a payments team and describes "Three interview rounds: recruiter screen, hiring manager deep-dive, and a panel with two senior PMs."

Phase 1 has Claude extract these values, where HM stands for hiring manager:

| Field | Value |
|---|---|
| Role title | Senior Product Manager |
| Team / function | Payments team |
| Key responsibilities | Own roadmap for checkout experience |
| Must-haves | 5+ years PM experience |
| Nice-to-haves | Fintech or payments background |
| Location | Remote-friendly, NYC preferred |
| Compensation | USD 160–185k base |
| Interview process | 3 rounds: recruiter screen, HM deep-dive, senior PM panel (2 people) |
| Offer delivery | DocuSign |

The three rounds named by the user become the three stages of the sample interview guide. In the recruiter screen, questions about career narrative, compensation, start date and remote setup are used to assess communication, baseline fit and logistics. For the hiring manager deep-dive, the guide supplies 5–6 behavioral questions with 2–3 follow-up probes apiece, covering roadmap ownership, payments context and prioritization under constraints.

The request says only that two senior PMs sit on the panel, and the guide gives each of them a competency. One panelist owns product judgment and looks at how the candidate makes tradeoffs. The other owns cross-functional collaboration and looks at how the candidate works with engineering and design. Their questions are pre-assigned so the candidate isn't asked the same thing twice.